The Files group of IAM actions on Claude Platform on AWS spreads five routes over four actions:

```text
ListFiles   GET /v1/files
CreateFile  POST /v1/files
DeleteFile  DELETE /v1/files/{id}
GetFile     GET /v1/files/{id}
            GET /v1/files/{id}/content
```

`ListFiles`, `CreateFile` and `DeleteFile` authorize listing, creating and deleting files. `GetFile` authorizes metadata reads and content downloads together. As a result, a principal limited to read-only access can download file bytes rather than merely list files.